**I'm writing error handling for the Claude API's beta External Storage endpoints. As I understand it, the duplicate-bucket and concurrent-change errors are 409s, while failed verification and a bad region are 400s. Correct?**

That is correct. `storage_already_registered` uses HTTP status 409 and means the organization already has undeleted External Storage for the bucket. `storage_changed_concurrently` also uses 409, for the case where another request changed the storage setting while this one was running.

The other two use HTTP status 400. `storage_verification_failed` means the storage failed verification and the request changed nothing, and `unsupported_region` means `provider_config.region` is not a region where External Storage is available. Since each status covers more than one error, `error_code` is what tells them apart.